**Why the egress test copies `ping`**

To start `ping` without privileges on a self-hosted Claude Code runner, the egress test works from a copy of the program, since copying leaves the file capabilities behind. Should that copy fail to run, the test exits with status 2 and prints `Set TMPDIR to a folder where a copy of ping can run`. Choose a folder that lets the copy execute. The location comes from `TMPDIR`, which `egress-check.sh`, the egress check script for the self-hosted Agent Proxy (public beta), sets near its top with `export TMPDIR=/tmp`.